**Q: My Mac kept showing "access data from other apps" prompts whenever Claude Code searched my home folder. I heard an update cut those down by skipping some Library folders. Is that what happened?**

Yes. On macOS, Claude Code 2.1.346 improved home-folder searches so that they cause fewer of those "access data from other apps" prompts. It did so by changing Claude's built-in `rg`, which now skips two folders:

- `~/Library/Containers`
- `~/Library/Group Containers`

The changelog's wording is fewer prompts, so the release doesn't promise that they are gone entirely. One consequence follows directly: a home-folder search with the built-in `rg` passes over the contents of those two folders.